The model ID `claude-sonnet-4-5-20250929` belongs to Claude Sonnet 4.5. Anthropic published a deprecation notice for it on September 30, 2026, and that notice set November 30, 2026, as the planned retirement date. The date was given for the Claude API. In the same notice, Anthropic recommended moving to Claude Sonnet 5.5.